Tomás, a data engineer, has a custom linter on his shell's search path and reaches Claude through Amazon Bedrock. Before handing a long job to Claude Code and walking away, he wonders whether the job will find the linter and stay on the same provider.

It will, provided he dispatches it from that shell. A Claude Code background session, a conversation that runs with no terminal attached and is managed in agent view (a research preview), runs with the `PATH` of the shell it was dispatched from. Its commands find the same tools his terminal does.

The session also keeps that shell's cloud provider selection, such as `CLAUDE_CODE_USE_BEDROCK` or `CLAUDE_CODE_USE_VERTEX`. Any `ANTHROPIC_DEFAULT_*_MODEL` aliases come along, as does a `CLAUDE_CODE_EXTRA_BODY` override he exported there. With his shell set up, Tomás opens the view from it:

```bash
claude agents
```